**Q: In the Zoom plugin's Android architecture for the Meeting SDK, the join and start logic sits in my Activity, right?**

No, the guide gives that job to a different layer. In the architecture that the partner-built Zoom plugin (in Anthropic's knowledge-work-plugins repository) lays out for Zoom Meeting SDK Android apps, the app UI layer is a wrapper, and it can be an Activity, a Fragment or a Compose wrapper. The meeting orchestration layer is separate from it. That layer is described as a state machine covering four steps: init, auth, join and start. So your Activity belongs to the UI layer, while the join and start steps, along with init and auth, belong to the orchestration layer's state machine.